**Is there an official Cerebrium plugin for Claude, or only community-made ones?**

The Claude marketplace lists a plugin called Cerebrium Skills, at claude.com/marketplace/plugins/cerebrium-skills, and its listing describes the contents as official. The listing opens with the words "Official Cerebrium agent skills and hosted docs MCP", which name the two kinds of thing the plugin provides. One is Cerebrium's agent skills. The other is a hosted MCP for Cerebrium's documentation, which appears among the included items as Cerebrium Docs and connects to cerebrium.ai. The marketplace page has an "Add to Claude" link for the plugin.